**Comparing /rewind, /compact and /clear in Claude Code**

Claude Code offers three ways to shrink a conversation. They differ in purpose and in how they treat the prompt cache, the saved server state that makes re-sending earlier turns cheap. The guidance below comes from Lydia Hallie's August 14, 2026 article "Maximizing the value of your Claude Code sessions".

| Command | What it does | When Hallie recommends it |
|---|---|---|
| `/rewind` | Cuts turns off the end of the conversation | The last few turns went somewhere you don't want to keep |
| `/compact` | Swaps the conversation for a shorter one | The earlier part of the same task is done |
| `/clear` | Stops prior context from being sent back to the model | You are starting something new |

Rewinding costs nothing, since everything before the removed turns remains cached. Compacting always costs something because it rewrites the whole conversation; only the system prompt ahead of the conversation keeps its cache match. The summary is cheap to write while the old conversation is cached, so a compaction run before a long break costs far less than one run afterward.

Trimming matters because every turn re-reads all the turns before it. One long session therefore costs more than the same work divided among a few short ones.

Two habits make the commands safer to use. Running `/rename` before `/clear` helps when the session will be wanted later. When compacting, you can tell `/compact` what to keep, or add a "Compact instructions" section to CLAUDE.md if the answer never changes.

Compaction also exists as an automatic safety net. Users on a 1M model who would rather have auto-compact where it used to be can restore it with this command, which needs Claude Code v2.1.221 or later:

```
/autocompact 200k
```